A game studio's tools programmer has given his agent a place to keep notes between runs and now wonders where those notes live on disk, and whether he must teach the agent a special way to reach them.

Claude Managed Agents mounts each memory store (a set of text documents that survives across sessions) as its own directory under `/mnt/memory/`, named with a slug of the store name. A store called "Demo Memory" appears at:

```
/mnt/memory/demo-memory/
```

The exact path is the `mount_path` value on the session's resource. The agent reads and writes there with normal file tools, so the agent toolset is required; it is enabled with `{"type":"agent_toolset_20260401"}`. A note about the mount is added to the system prompt automatically. Writes sync back across sessions that share the store.